An automated test for a plant-care chatbot compares the cost that a session reports with its spending cap and assumes the two tell the whole story. In one run the reported figure already equals the cap, but the session has not paused, and the developer wants to know why.

Claude Managed Agents (beta) uses two precisions. Enforcement of a session budget works from the exact, unrounded list cost, the total of what the session consumed at public list rates. The `list_cost` figures reported on the session and its events are whole cents, rounded to the nearest cent. A reported figure can read up to half a cent above or below the exact amount.

An exact cost of 49.6 cents, for instance, is reported as `"50"` while still under a `"50"` cap. To detect a pause at the budget, check for the session-level `stop_reason` of `budget_reached` instead of comparing numbers.